# Code review: a shell script that lists artifact details

The script under review calls the Claude API compliance endpoint `GET /v1/compliance/apps/artifacts/{artifact_version_id}` and prints one line about the artifact version.

```bash
curl https://api.anthropic.com/v1/compliance/apps/artifacts/$ARTIFACT_VERSION_ID \
    -H 'anthropic-version: 2026-10-21' \
    -H "Authorization: Bearer $ANTHROPIC_COMPLIANCE_API_KEY" \
  | jq -r '"version=\(.id) type=\(.artifact_type) title=\(.title) at=\(.created_at)"'
```

**The request is fine.** It sends the `anthropic-version` string header and passes the compliance API key as a Bearer token. One reviewer asked whether `x-api-key` was missing. That header is optional on this endpoint, so it does not have to be added.

**The `version=` label is attached to the wrong field.** In the response, `id` is the artifact ID, such as `claude_artifact_abc123`. The version's own identifier, such as `claude_artifact_version_abc123`, is in `version_id`.

**Two fields can be null.** `artifact_type`, a MIME-like type string such as `application/vnd.ant.code`, is either a string or null, and the same is true of `title`. The filter should supply a fallback for both.

**The `at=` label could be clearer.** `created_at` is a date-time timestamp for the creation of this artifact version, and the label should say so.

The corrected filter:

```bash
jq -r '"artifact=\(.id) version=\(.version_id) type=\(.artifact_type // "none") title=\(.title // "none") version_created=\(.created_at)"'
```

With these changes the output shows both identifiers under accurate names and handles an artifact that has no type or no title.